The "data retention required" error in the Claude API applies to models that require 30-day data retention. It occurs when an organization's legacy zero data retention (Legacy ZDR) arrangement doesn't cover the model being called. The API returns a 400 `invalid_request_error` with this message:

```text
In order to access this model, your organization or workspace must have data retention enabled.
```

Claude Mythos models are the exception and return a 404 `not_found_error`.